No signal-handling code is needed for one kind of self-hosted Claude Managed Agents (beta) worker. If sending SIGTERM or SIGINT should end the running tool call, report an error result for it and leave the session's work item in the `stopped` state, the `ant` CLI worker already behaves that way out of the box. That sets it apart from a worker built on the SDK's `EnvironmentWorker`, where wiring up cancellation is your job.